"Claude Corps Cohort 2: How to Become a Host Organization" was offered as a live webinar in two sessions, and both covered the same content. The program included an open Q&A, for which attendees were invited to bring questions about hosting, intake, matching and contracts. Everyone who registered was to get the recording. Anthropic, CodePath and Social Finance were the presenting organizations.